After two weeks away, a support engineer called Jin faces hundreds of unread team messages about an outage. He wants a digest of what was decided, a short update posted for the group, and a new colleague given access to the channel.

The Microsoft 365 connector, used with a work or school account, covers part of that list. Claude can read Teams channel and chat discussions, so the digest is possible. Posting the update depends on write actions, which administrators control: only when they are on for his organization can Claude send chat and channel messages. The third request is out of reach regardless, because Claude can't change Teams settings or permissions. Jin has to handle the colleague's access outside Claude. A personal Microsoft account wouldn't help with any of this, since it doesn't include Teams.